**Q: I remember `--kill-session-after-min` terminating every session that hit the limit on Claude Code self-hosted runners. Is that still how it works?**

Only on runners older than v2.1.260. Those versions terminated every session at the limit, after waiting at most the grace window for a running turn to finish. On v2.1.260 or later, reaching the limit doesn't terminate a session outright. The runner opens a grace window, 15 minutes by default, and uses it to release the session where it can, so the session can resume at its user's next message. You can change the window's length with `SELF_HOSTED_RUNNER_MAX_LIFETIME_GRACE_MS`. A session still on the runner when the window ends is terminated, and any running turn's work is lost. Self-hosted environments are in public beta on Team and Enterprise plans.